The decision tree in the Contact Center iOS preflight runbook, a checklist in the partner-built Zoom plugin for Claude, has an entry for missing events: "Events missing -> listener registered too late or detached unexpectedly." Both causes concern the listener. Late registration runs against the runbook's own lifecycle order for Zoom Contact Center, which places registering listeners and delegates before any actions.